An `oauth2_jwt_bearer` credential lets Claude Tag run the exchange that RFC 7523 describes. Claude Tag signs a JSON Web Token (JWT) with RS256, trades it for an access token at the URL in `token_endpoint`, and adds that token to Claude's request in the `Authorization` header. The optional integer `jwt_lifetime_seconds` sets how long the JWT is valid, with a default of 300. You add this type through the Claude Tag API, which is in beta for Claude Enterprise organizations only.